When a buyer adds a supplier to a sourcing event after already approving a batch of quote-request emails, the earlier yes does not carry over to the newcomer. That approval applied only to the drafts the buyer saw and the suppliers those drafts addressed. The added supplier needs a separate draft, and the buyer must see it before any record about it is made. This scope of approval belongs to the send gate, the rule leaving all sending to the buyer in the Claude for Manufacturing plugin's supplier-quote-request skill.